Before deciding what to send next, a family-history app has to know whether the API still owes Claude a lookup. The app runs slow record searches as async tool calls on the Claude Messages API, and its requests also include server tools and the MCP connector. So far the loop looks only at `stop_reason`.

The check is a matter of matching IDs. A `server_tool_use` or `mcp_tool_use` block has no result yet when no later block in the same response carries its `id` as `tool_use_id`. In Python, over the response's blocks as parsed JSON:

```python
def pending_calls(blocks):
    pending = []
    for i, block in enumerate(blocks):
        if block["type"] in ("server_tool_use", "mcp_tool_use"):
            later = blocks[i + 1:]
            if not any(b.get("tool_use_id") == block["id"] for b in later):
                pending.append(block["id"])
    return pending
```

The API runs any call found this way when the next request arrives. What that request should contain depends on the response's `stop_reason`.